An eval harness that records tool use for a hillclimb report writes each call and each result as its own item in one list of turns. A call carries `role`, `name` and `content`; a result carries `role` and `content`.

```json
[
  { "role": "tool_call", "name": "lookup_order", "content": "{ \"id\": 7 }" },
  { "role": "tool_result", "content": "{ \"shipped\": true }" }
]
```

The built-in hillclimb adapter loads such a list as is, treating it as `Turn[]` from the hillclimb state schema (v2). The file it looks in is `traces/<id>.json`.